**Q: Which seat types get the new Claude projects? We have a mix, and I'd rather not promise it to people who can't open it.**

It depends on the plan. On a Team plan, every seat works with the new version of projects, which is in public beta. On an Enterprise plan, Premium seats and Standard seats both work, and so do usage-based seats, with one exception: Lite. So the people to leave out of your promise are Enterprise users on Lite seats. A supported seat isn't the only requirement, because Projects also has to be on for the organization, and Enterprise users with custom roles need the right capabilities assigned.